`permission_policy` is an optional attribute on the `grep`, `read` and `web_fetch` tool configs of `anthropic_beta_bedrock_agent`, the resource in the Anthropic Terraform provider that defines a Managed Agents agent on Amazon Bedrock. It controls whether calls to the tool are auto-approved or require confirmation. Three nested attributes are defined inside it, all optional: `always_allow`, `always_ask` and `auto`.

```terraform
tools = [{
  agent_toolset_20260401 = {
    configs = [{ read = { permission_policy = { always_ask = {} } } }]
  }
}]
```